A pull request at a boat-charter marketplace proposes a one-line search and replace in the proxy configuration, swapping the agent server's old path prefix for the new one. The reviewer is asked to approve it ahead of an upgrade from 0.16.0.

The reviewer should ask for a copy instead of a swap. When self-hosted Claude Managed Agents is upgraded from 0.16.0 or earlier, both prefixes stay in use. The new release calls `/cma-server/`, and old sandboxes and the console on the server still use `/cma-onprem/`. A rename would leave the console and old sandboxes without their rules, while doing nothing can make requests to the new release fail.

The corrected change duplicates every `/cma-onprem/` rule for `/cma-server/` and leaves the originals in place. The same holds for a firewall with path rules. This work is done while the old release is still running.